A finance controller plans to have AI pick out expense reports for a closer look and asks counsel whether the AI policy needs changing first.

Counsel can describe the plan to the policy-monitor skill of the ai-governance-legal plugin (GitHub repository anthropics/claude-for-legal), which starts direct query mode:

```
/ai-governance-legal:policy-monitor "We want to use AI to automatically flag expense reports for review"
```

The skill has Claude extract from the description the AI system or capability being introduced, what it does (assistive, automated decisions, content generation), and whom it affects (employees, customers, third parties). Claude also extracts the vendor or model involved, whether there is human review or full automation, whether affected parties are told AI is involved, and any data flowing to a vendor that wouldn't be expected.

If the description is vague, the skill tells Claude to ask one clarifying question rather than run a long intake, because direct query mode should be fast.